More time for helping homeowners and less time spent wrestling with software is the result that one Claude plugin promises to restoration and remodeling teams. It aims to get there by making estimating quicker, more intuitive and simpler to review. These are the stated aims in the Claude marketplace listing for Verisk XactRestore, the plugin that lets professionals build estimates in XactRestore by describing the work.